A systems administrator keeps six windows open in GNU screen on a build server, with Claude Code in one of them. She wrote a hook, a script that Claude Code runs automatically at a set point, so that her terminal pings her when Claude needs attention. The ping arrives when she is watching Claude Code, but never while she is tailing logs in another screen window.

Her hook isn't broken. It returns an OSC escape sequence in the `terminalSequence` field of its JSON output, and Claude Code writes that sequence for it. Inside GNU screen, though, a sequence sent from a background window never gets through to the terminal application. To receive the notification, she has to leave Claude Code's window as the one that screen is currently showing.